**`BetaRefusalFallbackInterceptor` and half-finished answers**

`BetaRefusalFallbackInterceptor` is what the Java Claude SDK calls the client-side refusal fallback middleware (beta), which reruns a refused request on a model from your fallback list. During streaming, it asks that model to continue the partial output, provided that the refusal allows a continuation. The API may reject a retry in that form. In that case the interceptor sends the retry one more time without the continuation. The middleware in Python, TypeScript, C#, Go, PHP, and Ruby follows the same rule.